At-least-once delivery is the guarantee behind the Activity Feed of Anthropic's Compliance API. A traversal that paginates correctly returns every activity, but not necessarily only once: retrying after a partial failure can deliver activities that the client has already stored. The remedy is to deduplicate on the activity `id` field when writing records.

```text
page = GET /v1/compliance/activities?before_id={cursor}&limit=5000
for activity in page.data:
  if activity.id is not already stored:
    store(activity)
```